# A cold-call-prep Session from Start to Finish

This sequence follows the cold-call-prep skill in the Law Student plugin, published in Anthropic's anthropics/claude-for-legal repository.

**Opening.** Claude identifies the reading the student must prepare.

**Prediction.** The skill calls for 6-10 likely questions, weighted to the professor's known tendencies. Facts and Holding questions usually rank first, ahead of three harder categories. Reasoning questions probe why the court ruled as it did, which arguments it turned down, and what a dissent argued if there was one. Application questions alter a fact and ask whether the outcome holds, compare the case with an earlier one in the syllabus, or ask for the limiting principle, meaning where the rule stops. Policy questions ask what policy the court is protecting, whether the rule makes sense, and what the alternatives are.

**Drill.** Claude asks a question and waits. It pushes back, narrows the question when the student is stuck, and does not hand over answers.

**Halt, if a question sounds real.** The skill's real-matter check tells Claude to stop when a student seems to be describing an actual situation. One sign is enough: a real name, address or date, a specific dollar amount, a deadline measured in days, or wording like "my landlord/boss/parent/friend" or "I got a ticket/letter/notice." Claude declines to give legal advice and says the person needs an actual lawyer. The options it names are legal aid, the school's clinic, a private attorney if there's money, or a lawyer referral service such as the jurisdiction's bar association, law society or legal aid body.

**Close.** After the drill, Claude writes a summary that labels questions strong, shaky or missed and tells the student what to re-check before class.